# Configuration Review: A Draft Claude LTI Developer Key

An LMS administrator asked a colleague to check a draft Canvas developer key for the Claude LTI, the LTI 1.3 integration that connects Claude for Education to Canvas. The draft read:

```
Redirect URIs:                  https://claude.ai/lti/launch
Target Link URI:                https://claude.ai/api/lti/login
OpenID Connect Initiation Url:  https://claude.ai/lti/launch
JWK method:                     https://claude.ai/api/lti/keys
Privacy Level:                  (not changed)
Placements:                     (defaults left in place)
```

**Target Link URI and OpenID Connect Initiation Url are swapped.** The Target Link URI should match Redirect URIs exactly, so both fields take https://claude.ai/lti/launch. The login address, https://claude.ai/api/lti/login, belongs in the OpenID Connect Initiation Url field.

**Redirect URIs and JWK method are correct.** The launch address is right for Redirect URIs, and https://claude.ai/api/lti/keys is the value the JWK method field expects.

**Privacy Level has not been set.** It sits under Additional Settings, and the Claude LTI setup toggles it to Public.

**Placements still hold the defaults.** Anthropic's recommendation is to remove those and add "Course Navigation" and "Assignment Edit."

The revised key:

```
Redirect URIs:                  https://claude.ai/lti/launch
Target Link URI:                https://claude.ai/lti/launch
OpenID Connect Initiation Url:  https://claude.ai/api/lti/login
JWK method:                     https://claude.ai/api/lti/keys
Privacy Level:                  Public
Placements:                     Course Navigation, Assignment Edit
```

With these corrections made, the administrator can click "Save" and toggle the key to On.